**Where do I find the changelog for Claude Code? I checked the platform release notes and didn't see it.**

Those notes cover a different set of products. The Claude Platform release notes list changes to the Claude API, the client SDKs and the Claude Console, with the newest entries at the top. Claude Code keeps its own history in `CHANGELOG.md`, in the `anthropics/claude-code` repository on GitHub. Claude Apps have a third location: their release notes are published in the Claude Help Center. For a change to an API endpoint, an SDK or the Console, read the platform release notes. For Claude Code, go to the GitHub changelog.